# Worked example: managed Claude Code settings for a Windows team

An administrator deploys managed settings, the organization-wide Claude Code configuration, for developers on Windows:

```json
{
  "companyAnnouncements": [
    "Welcome to Acme Corp! Review our code guidelines at docs.example.com",
    "Questions about the build? Ask the platform team."
  ],
  "defaultShell": "powershell",
  "autoContinueAtUsageLimit": false
}
```

**At startup**, a developer sees an announcement. Because the `companyAnnouncements` array holds two strings, a different entry, picked at random, can appear at each launch after that developer's first. Without the key, no announcement would show. The key is also legal in user, project, and local settings.

**On typing a `!` command**, the developer expects PowerShell. The `!` prefix in the input box marks a shell command that Claude Code runs directly and adds to the session, and `defaultShell` selects `"bash"` or `"powershell"` for it. The usual default is `"bash"`, or `"powershell"` on Windows when Bash isn't available. The value chosen here works only while the PowerShell tool is on, which takes `CLAUDE_CODE_USE_POWERSHELL_TOOL=1`. With the tool off, the commands fall back to Bash. The fallback also runs the other way: `"bash"` gives way to PowerShell when Bash isn't installed.

**When a claude.ai usage limit stops a session**, Claude Code doesn't start waiting for the reset by itself, since `autoContinueAtUsageLimit` is `false`. The default, `true`, would wait in the open session and continue the task after the reset. The developer can still begin a wait from the usage-limit options menu. This key requires v2.1.234 or later.

**In `/config`**, the **Continue automatically at usage limit** row is missing. It normally writes the key to user settings, and Claude Code hides it while managed settings or `--settings` set the key.